A publisher who wants to review performance, troubleshoot a deal, pause or resume a deal, or create a site and its ad tags in PubMatic can ask for these things in natural language from Claude. New deals can be created and existing ones updated the same way. These tasks fall under three capabilities tied to the Publisher account type: reporting and insights, deal and PMP (private marketplace) operations, and inventory. All three belong to the PubMatic MCP (Model Context Protocol) connector in the Claude marketplace.